A research assistant writing up notes on agent tooling needs to record when a published demonstration was run, on which model, and whether the agent doing the work could have copied the answers. For the recorded run in `examples/support-desk/example-run/` of Anthropic's `anthropics/single-agent-loop-kit` repository, the details are stated. The run was made on 2026-10-08 with this setting:

```
KIT_MODEL=claude-opus-5
```

It used two reps (repeated passes over the eval tasks) per variant, and there were no harness errors. Claude Code did the work from the runbook prompt. It did so without seeing `ANSWER-KEY.md`, which holds the verdict each subagent was built to deserve, or `single_loop/`, which holds one end state: the same support agent written as a single loop. The assistant can therefore note that neither the answer key nor the reference end state was in view during the run.